**Telling the reviewer what to judge**

Kwame leads a small mobile team. His automated review step asks Claude only "Is this code good?", and he has not said what good means, when to approve, or whether the reviewer should write its own version.

The example evaluator prompt in the Claude Cookbook's evaluator-optimizer recipe (December 2024), a pattern where one LLM call generates and another gives feedback in a loop, settles all three questions. First, it lists explicit criteria:

```
Evaluate this following code implementation for:
1. code correctness
2. time complexity
3. style and best practices
```

Second, it tells the model to evaluate only and not attempt to solve the task, which leaves the writing to the generating call. Third, it sets a strict bar for approval:

```
Only output "PASS" if all criteria are met and you have no further suggestions for improvements.
```

Kwame can keep this structure and substitute his team's criteria.